**Using `--cloud` or `--teleport` while an API key is active**

Starting, resuming, or messaging a Claude Code cloud session from the shell can be denied by the policy of the organization that owns the session's API key. Versions older than v2.1.296 simply told you to contact your organization admin in that situation. Since v2.1.296, a denied `--cloud` or `--teleport` run identifies the key instead: `Cloud sessions are disabled by your organization's policy. This session is using ANTHROPIC_API_KEY, so Claude Code checked the policy for the organization that key belongs to. Cloud sessions use your claude.ai login.`